**Why dictation in Claude for M365 excludes third-party authentication**

Dictation, the Claude for M365 feature for speaking prompts in desktop Excel, PowerPoint, Word, and Outlook, is not offered with third-party authentication. In third-party environments, such as a connection through Amazon Bedrock, Google Cloud Vertex AI, Microsoft Foundry, or an LLM gateway, Claude for M365 does not send prompts to Anthropic directly. Spoken audio is effectively a prompt, so the feature is left out of those environments.